Effort that appears unchanged in the middle of a Claude API tool loop may simply be waiting. If the turn before the change held nothing but `tool_result` blocks, the new level applies once a user turn with new input arrives. This is how per-message effort works: an empty-content `role: "system"` message with `output_config: {effort: ...}`, under the beta `mid-conversation-output-config-2026-07-01`. Models offering it are Claude Opus 5, 5.5 and 5.6, Claude Sonnet 5.5 and 5.6, Claude Fable 5.1 and 5.2, Claude Mythos 5.1 and 5.2, and Claude Haiku 5.5 with thinking on.